**Memo to a teammate moving from a hand-written tool loop to the runner**

Your old loop appended every message itself, and most of that code can go. The tool runner in the Claude SDKs, currently in beta, holds the conversation state for you. Whenever Claude's response includes tool calls, the runner records the assistant message and the tool results in its history and carries on. When a response arrives without tool calls, the loop is over.

Three situations still justify touching the history: you want to assemble the tool result in your own code, you want to add a follow-up message, or you want to discard a response and try the turn again. In each one you change the runner's messages inside the loop body, using whichever method your SDK provides.

Doing so has a price. For that iteration the runner appends nothing, and a valid conversation becomes your responsibility. If the turn should count, supply the assistant message and a tool result yourself.

Our Python service nudges Claude toward brevity after each tool call, and the pattern looks like this, where `runner` comes from `client.beta.messages.tool_runner(...)`:

```python
for message in runner:
    if message.stop_reason != "tool_use":
        continue

    tool_response = runner.generate_tool_call_response()
    if tool_response is not None:
        runner.append_messages(
            message,
            tool_response,
            {"role": "user", "content": "Please be concise."},
        )
```

Notice that the single `append_messages()` call carries three things: Claude's message, the tool result and the follow-up. Notice too that turns without a tool call never reach it. Those turns leave the state alone, and that is what allows the loop to end.